**New here. Does `claude_file_viewed` in the Compliance API Activity Feed prove that somebody opened the file and looked at it?**

No. A `claude_*_viewed` activity means that a Claude app loaded content, not that a person viewed it. The Activity Feed records types such as `claude_chat_viewed`, `claude_file_viewed`, and `claude_project_viewed` each time a Claude app loads the chat, file, or project from Anthropic's servers. Repeated loads are not deduplicated, so five loads of the same file produce five activities. Read your entry as "an app fetched this file from the server." The apps sometimes load content in the background, which is one reason a load and a person's view are separate things.